**A user hits Stop in our UI while the Claude Managed Agents session is sitting on a tool approval prompt. Will an interrupt even get through in that state?**

Yes. `user.interrupt` is one of the four settle events, the events that resolve work already in progress instead of starting new work:

```
user.interrupt
user.tool_confirmation
user.tool_result
user.custom_tool_result
```

Settle events are accepted when a session is waiting on your client (`stop_reason: requires_action`), and also when it is paused at its budget (`budget_reached`). So your Stop button can send `user.interrupt` in either state. If the user answers the approval prompt instead, `user.tool_confirmation` is accepted for the same reason.